Connectors that apply to Claude for Microsoft 365 in Claude for Government are contacted directly by the add-in's pane on each device. Every such connector must therefore be reachable from users' networks. It must also accept cross-origin requests from the agency's Claude for Government host, which is the add-in's origin. An administrator confirms both points before deploying this Office add-in, which is in early access in Claude for Government.